Three skills, each marked in the README as requiring an S&P Global LLM-ready API subscription, make up one partner-built plugin in the anthropics/financial-services repository. One previews earnings reports (Earnings Previews), one summarizes M&A and deal activity (Industry Transaction Summaries), and one generates short company documents in Word (Tearsheets). The plugin that holds all three is the S&P Global Plugin.